When a Python client retrieves a prompt from a Model Context Protocol (MCP) server, what comes back is a conversation made of messages that can go straight to Claude as input. That ready-to-send conversation lives in the `messages` field of the session's result, which explains why the client's `get_prompt` method ends by returning `result.messages`.

```python
async def get_prompt(self, prompt_name, args: dict[str, str]):
    result = await self.session().get_prompt(prompt_name, args)
    return result.messages
```